**The "Create key" button**

"Create key" is the button in the Claude Console that generates a new Claude API key. It is on the API keys page at platform.claude.com/settings/keys, the same page where existing keys are deleted. One occasion for clicking it is after revoking a key that may have been compromised. Save the key that it produces somewhere secure, such as a secrets management system, and avoid keeping it in version control.